Claude Duet, Anthropic's agent that acts for a user, pays for purchases with a one-time card from a wallet like Link from Stripe. The card is limited to the merchant and the amount of that purchase. The user sees the item and the total, and approves the purchase in their Link app. According to Anthropic, the user's real card number isn't shared when payment is made this way.